**Lab exercise: keep a terminal assistant responsive during a ten-minute build**

*Setting.* You are writing a Python terminal chat for a Claude Managed Agents session created with async tools, so the agent can talk to the user while tool calls run. Two custom tools, which your code executes, are available: `run_build` takes ten minutes, and `publish_build` arrives with `evaluated_permission` set to `ask`. Both write to one log file.

*Task 1: move the build off the loop.* The loop that reads the event stream must keep reading while a slow tool works. Hand the call to a background thread, and protect the log, since calls may execute simultaneously.

```python
import threading

log_lock = threading.Lock()  # held by either tool while it writes to the log

def start(call):
    threading.Thread(target=run, args=(call,)).start()  # run() is your code
```

*Task 2: separate the keyboard from the stream.* Read the user's input outside the stream loop. Forward every message with `events.send` the moment it is entered, open calls or not.

*Task 3: handle the approval.* When the `publish_build` event arrives, have the user allow or deny it and send that decision. After an allow, call `start` once the server has echoed the confirmation, and no sooner.

*Task 4: survive the silence.* If nothing else happens during the build, several minutes can pass without an event, and the server can then end the stream with no error. Streams can also simply drop. In both cases reconnect, read the history for missed events, and repeat until the turn is over.

*Check.* Type a question three minutes into the build and confirm that it is sent right away.